**Q: I'm new to this. Besides asking open questions about a company, what concrete things can I do once Bigdata.com is added to Claude?**

The Bigdata.com listing in the Claude marketplace names several specific actions. You can pull tearsheets in four kinds: company, ETF, country and market. You can check the earnings calendar. And you can screen names, meaning filter them, by sector or by metric. As an example of how these fit together, someone could screen a sector by a metric, look at the earnings calendar, and then pull a company tearsheet for each name of interest, all through Bigdata.com inside Claude.